A chief of staff sends a restricted invitation for a leadership offsite. Later a team lead asks Claude what's on his calendar, and Claude describes the offsite, although it won't open the invitation email.

The company has turned on sensitivity label blocking, a beta for Claude Enterprise plans in which Owners choose Microsoft Purview sensitivity labels that Claude won't work with. The Microsoft 365 connector applies that list to email and certain file types, but not to all Microsoft 365 content. Calendar events, Teams messages, meeting transcripts, and SharePoint pages and lists aren't checked. A blocked meeting invitation can therefore still be read as a calendar event.

For the next offsite, the chief of staff could put the agenda in a Word document with a blocked label, a file type the connector does check, and keep the event description short.